A decision record in the Model Context Protocol (MCP) project is the public documentation of a decision, and SEP-994 (created 2025-07-17) lists five things it includes. These are the decision makers, the background context and motivation, the options that were considered, the rationale for the chosen approach, and the implementation steps.